**Explaining a change in connector adoption figures**

Connector numbers could shift for counting reasons once the November 20, 2026 session change reached a chat. In the Claude Enterprise Analytics API, some users of such chats could be dropped from Get Connector Usage, lowering `managed_auth_distinct_user_count` and `individual_auth_distinct_user_count`. Other connector, skill, and plugin usage counts could rise or fall. List User Activity, for most chats, divided connector use at the session start between `chat` and `sessions`, like messages. The combined total could go up or down for both `distinct_connectors_used_count` and `connectors_used_count`.